**Why does `terraform plan` fail after I changed `display_name` on my `anthropic_skill`?**

That edit replaces the skill, and deletion protection is blocking the replacement. In the Anthropic Terraform provider, two changes force a replacement of an `anthropic_skill`: a new `display_name`, and a new `name` in `SKILL.md`. Replacement deletes every version of the skill, so make sure that you can accept losing them.

The `deletion_protection` argument defaults to `true`, and a plan that would replace a protected resource fails. Turn it off before you make either change. The provider reads the setting from state, so it needs its own apply: restore the old name, apply the line below, and then make the rename in a second apply.

```hcl
deletion_protection = false
```